In a very large repository, a game developer uses Claude Code in auto mode, one of its permission modes. She asks Claude to throw away some experimental edits, and the git command that would discard them is blocked for the moment. She wonders why.

The cause is a trade-off made in Claude Code 2.1.329. That release changed auto mode to run `git status` less often, so that most requests wait less in large repositories like hers. The consequence is that a git command that discards changes may be blocked until the working tree, the checked-out files on disk, is checked. Such a block is an expected result of the change, tied to the working tree not yet having been checked.